Greeting-card verses are meant to trickle onto the preview pane of a PHP print shop as Claude composes them. For this one streamed request the developer wants a five-second limit on the wait, and copied in the `'transporter'` setting that works for the shop's ordinary calls. It changed nothing.

For a per-request timeout on `createStream()`, the Claude API PHP SDK ignores `'transporter'`. The key to use in `requestOptions:` is `'streamingTransporter'`:

```php
use GuzzleHttp\Client as GuzzleClient;

$stream = $client->messages->createStream(
    model: 'claude-opus-5-6',
    maxTokens: 1024,
    messages: [['role' => 'user', 'content' => 'Write a birthday verse.']],
    requestOptions: [
        'streamingTransporter' => new GuzzleClient(['timeout' => 5.0, 'stream' => true]),
    ],
);
```

Keep `'stream' => true` on that Guzzle client. With it, the timeout limits only the wait for the response to start. Without it, nothing arrives until the whole response has, and the timeout limits the entire stream.